Amara set up an hourly dependency check in Claude Code, upgraded a few days later, and resumed the session. A colleague told her such checks last a month, yet hers disappeared one week after she made it.

The lifetime of a recurring session-scoped scheduled task depends on the version that created it. Before Claude Code v2.1.330, recurring tasks expired after 7 days. The current limit is 30 days. Fixed-interval loops, such as `/loop 15m`, and other recurring tasks created on those earlier versions keep the 7-day limit, so upgrading didn't extend Amara's check.

To keep an older task going, she cancels it and recreates it before it expires. A task created on v2.1.330 or later expires 30 days after its creation. Cloud scheduled tasks and Desktop scheduled tasks are the alternatives for longer-lived work.